**Q: I'm building a little scheduling UI as an MCP App. Do I really have to integrate with every service my users rely on, like their email providers? That sounds like endless maintenance.**

You don't have to. An MCP App, an interactive interface that a Model Context Protocol (MCP) server renders inside a host's chat, can delegate actions to the host. The host can then invoke the capabilities and tools the user has already connected, subject to the user's consent. Your app requests an outcome, such as "schedule this meeting", and the host routes the request through the user's existing connected capabilities. That spares each app from implementing and maintaining direct integrations of its own, for example with email providers.